If an MCP server called `a__b` or `a_` relied on a Claude Code allow rule written as `mcp__a`, that rule stopped covering it in version 2.1.299, released October 14, 2026, because a rule now matches only the server it names. The fix is to spell out the server's whole normalized name in the form `mcp__<server>__*`. The release applied matching behavior to the `tools:` list of an agent, which picks up tools from the named MCP server alone; when the server's name includes a double underscore, the entry to write is `mcp__<whole name>__*`.